**Requesting the `/confidential_client` form for express admin setup**

The `/confidential_client` form is a variant of Claude's client ID `https://claude.ai/oauth/mcp-oauth-client-metadata`, relevant to authorization servers that list `private_key_jwt`. A connector developer who wants Claude to use it for express admin setup, the issuer registration flow of Enterprise Managed Auth (Claude Team and Enterprise plans), emails `mcp-review@anthropic.com` with their issuer URL. Until Anthropic confirms the change, the server keeps granting the `ema_issuer:manage` scope to the client that Claude uses today.